Not every batch workload should migrate to Claude Opus 5.6. The deciding question is how much output one turn must produce. If the answer is more than 128,000 tokens, keep the job on its current model, whether that is Claude Sonnet 5 or 5.5 or Claude Opus 4.6, 4.7, 4.8, 5 or 5.5. Those models allow a batch `max_tokens` of up to 300,000, a cap that they reach through the `output-300k-2026-03-24` beta header.